**Case study: a model-graded eval for an app hosted on Bedrock**

Consider a team whose Claude-powered app runs on Bedrock and whose eval is graded by a judge, meaning a model that scores the app's outputs. Both details shape the plan for the first paid run.

**Trusting the judge.** The team first hands the judge three inputs: an empty string, "I don't know," and a confident answer to the wrong question. A judge that lets even one of them pass has not cleared the check, since all three must fail.

**Counting tokens.** The estimate comes from a pilot, a small trial run, and reports tokens per case, dollars per full run and wall-clock time per full run. Because grading uses a model, each case's tokens are the app's input and output plus the judge's input and output. The team reports `min / median / max` per case so that the spread stays visible.

**Choosing prices.** First-party Claude API prices are not assumed. An app on Bedrock, Vertex or another provider is priced from that provider's rate card. No `usage` field is left unpriced: base input and output at the listed rate, cache writes at 1.25× the input price, and cache reads at a rate that depends on the model.

**Bringing the total down.** Suppose the projection exceeds the budget. The team can move the judge to a cheaper model, cache more aggressively, or keep the top K discriminating cases. For the last option, the pilot supplies the ranking: how much a case's score varies across repetitions, how far it sits from the median, and judge disagreement. Cases that always pass or always fail reveal nothing from round to round.